**Why `claude plugin validate` warns about top-level `themes` or `monitors`**

A plugin author who ran `claude plugin validate` on Claude Code 2.1.129, released May 6, 2026, got a warning if the manifest declared `themes` or `monitors` at its top level. Such declarations kept working, so this was a warning about placement. The location that release designated for both is inside the manifest's `"experimental"` object:

```
"experimental": { ... }
```